**Review of a draft plan for a Claude Enterprise seat migration**

An IT team that provisions users with SCIM drafted a plan for the move from Standard and Premium seats to the Claude Enterprise usage-based seat. The reviewer's comments follow each item.

**"Record the new organization UUID."** Remove this item. The migration creates no new org, and the organization ID and UUID remain the same.

**"Redo SSO and domain verification, and replace Compliance API keys."** None of this is needed. SSO, domain verification, Compliance API access and keys, admin roles and permissions, feature and capability toggles, and user accounts and sessions are all unchanged.

**"Warn staff that projects and chat history will reset."** This warning is wrong. Conversations, projects, memories and uploaded files are preserved, and active Claude Code sessions do not change. Users may see their profile label read "Claude Enterprise".

**"Rename identity provider (IdP) groups to match the new seat."** Any renamed group must be re-synced at Organization settings → Organization and access → User provisioning → SCIM directory sync → Sync. If the IdP name stops matching what is configured in Claude.ai, that group's members lose access to the organization until the mappings are updated.

**Missing item: group coverage.** Every group that needs seats under the new consumption model has to be listed in the Enable group mapping table, found under SCIM directory sync.

**Missing item: checks after the flip.** Confirm seat counts in Organization settings → Billing, spot-check seat assignments in Organization settings → Members, and verify org-level and individual spend caps in Organization settings → Usage. With group mappings enabled, also confirm that group assignments reference the new seat type.